An engineer at a tutoring startup runs agent sessions in containers on the company's own host. She wants the agent's saved notes to be present when a session starts and its changes to be kept afterward.

The `docker-memory/` demo for Claude Managed Agents shows how. It is in `managed-agents/self-hosted-sandboxes` of Anthropic's `claude-quickstarts` repository and adds a memory store to the plain `docker/` setup. The host side is unchanged: the same `ant` CLI poller, `ant beta:worker poll`, claims sessions from the environment's work queue. The container is what differs. It runs the Python SDK's `EnvironmentWorker`, which does three things:

1. Downloads the session's memory store to `/mnt/memory/...`.
2. Syncs edits back.
3. Exits.

The memory store itself is defined as a file under `memory_stores/`, and `ant apply .` creates it along with the agent and the environment.